Orchestration patterns and endpoint path names are found in two different places in the Zoom plugin for Claude. For patterns, a developer goes to the rest-api skill's `../examples/` folder, which should not be treated as canonical for path names. To discover Zoom Contact Center API endpoints or take inventory of them, the right place is the plugin's Contact Center reference, `contact-center.md`, which itself states this division of roles.